Who made the change decides whether it can invalidate replayed thinking on the Claude API. Content that the API itself adds or rewrites is harmless to earlier thinking blocks, whether it compacts the conversation server-side, applies context editing, clears thinking or injects its own text. The reason is the point of comparison: the API examines the request in the form that the client submitted. That comparison is the preserved-thinking prefix check, and a search for its failures should focus on what the client sends.